**Q: Can each session of my Claude Managed Agents agent on Amazon Bedrock get its own S3 skills folder? Do I substitute the session ID myself?**

The service does the substitution. In an `s3_mount` skill entry of the beta Create Agent endpoint, a folder name in `s3_uri` can be the template variable `{session_id}`. Send those characters as written, and the service replaces them with each session's own ID when that session is created.

```json
"s3_uri": "s3://example-bucket/skills/{session_id}/"
```

The value has the form `s3://bucket/folder/` with one or more folder names, and it can be up to 1024 characters with any `{session_id}` filled in. The bucket must be a general purpose bucket, identified by its name and not by an access point alias.